A public relations consultant has a client, a well-known executive, who wants an unflattering episode to disappear from Claude's answers. The client believes that asking for erasure obliges Anthropic to agree, and the consultant needs to set expectations before anything is sent.

The executive can make a privacy rights request relating to Anthropic's training data, but the outcome is not guaranteed. Privacy rights are not absolute. Anthropic may decline a request if it has a lawful reason for doing so, and one example of such a reason is a public interest in the information staying available. Anthropic considers the specific circumstances in accordance with local legal requirements. If the executive feels the request was not adequately addressed, he has the right to lodge a complaint with his local supervisory authority.